**Exercise: find two mistakes in a model entry**

The entry below adds `acme-reasoner` to the model catalog of a self-hosted Claude Managed Agents server through `models.settings`. Assume that the model has no built-in effort levels or default, that its output limit is 32,000 tokens, and that its gateway rejects forced tool calls.

```yaml
models:
  settings:
    acme-reasoner:
      fast_supported: false
      forced_tool_choice_supported: false
      effort_supported: true
      effort_levels: [low, medium, high]
      effort_default: max
      thinking: enabled
      thinking_budget: 8000
```

**Mistake 1: `effort_default`.** This field is the effort level for a session whose agent doesn't name one, and it has to appear in `effort_levels`. `max` is a valid level in general (the full set is `low`, `medium`, `high`, `xhigh`, and `max`), but this entry doesn't list it. Deleting the line won't help: with `effort_supported: true`, a model lacking a built-in default requires `effort_default`, just as one lacking built-in levels requires `effort_levels`. Use `effort_default: medium`.

**Mistake 2: missing `max_tokens`.** An added model defaults to `64000`, except when its ID is a known model's ID followed by a hyphen and more text. The value is used on each model call and can't exceed the output limit, so add `max_tokens: 32000` or lower.

**Correct as written.** `thinking` picks the mode that the server requests, either `enabled` or `adaptive`, and `thinking_budget` is the token budget sent with `enabled`. Setting `forced_tool_choice_supported: false` suits this gateway: the server would force a single tool only to run a `web_search` or `web_fetch` call, and with `false` it never does on this model.